**Q: Our cloud provider base URL is a friendly hostname that redirects to the real server. Will that work for Claude Code through the Enterprise Admin Console, and is there anything else that could trip us up?**

The redirect won't work. Claude Code doesn't follow a redirect of a model request to another server, so enter the final address in **Bedrock base URL**, or the same field for another cloud provider, on the **Connection** page.

Two more things deserve a check. Each developer approves the address in a prompt before an interactive terminal session uses it, so tell them to expect that prompt. Also look at the managed settings on developers' computers, because a cloud credential or custom request headers there can stop Claude Code from using your connection.